**`firstCall` and the `input_required` result in TypeScript**

`firstCall` is the function in Anthropic's TypeScript sample (`@modelcontextprotocol/server` 2.4.0) that answers the first call of a Claude file upload under the experimental MCP extension `io.modelcontextprotocol/files`. It refuses a file with inline `data` by returning a `complete` result with `isError: true`. Otherwise it returns `input_required` with `requestState` and one upload target. `createTarget` is a developer-defined function that supplies the signed URL and `requestState`.

```ts
const FILES = "io.modelcontextprotocol/files";

async function firstCall(params: any, ctx: any): Promise<any> {
  const { file } = params.arguments;
  if (file.data !== undefined) {
    return {
      resultType: "complete",
      isError: true,
      content: [{ type: "text", text: "This tool doesn't take a file's data in the call." }]
    };
  }
  const { url, requestState } = await createTarget(params, ctx);
  return {
    resultType: "input_required",
    requestState,
    _meta: {
      [FILES]: {
        uploads: [{ fileId: file.id, url, headers: { "Content-Type": file.mimeType }, credentials: "omit" }]
      }
    }
  };
}
```